**Disabling a Claude API key from the command line**

To shut off an API key permanently from a shell, send a bodiless POST with curl to the key's `/revoke` path on `api.anthropic.com`. No payload is needed, because the key's ID sits in the URL, here as `$API_KEY_ID`. Authentication goes in the `Authorization: Bearer` header. There is no way to reverse the result. The command below calls the Claude API's Revoke API Key endpoint.

```bash
curl https://api.anthropic.com/v1/organizations/api_keys/$API_KEY_ID/revoke \
    -X POST \
    -H 'Content-Length: 0' \
    -H 'anthropic-version: 2026-10-21' \
    -H "Authorization: Bearer $ANTHROPIC_API_KEY"
```